**Surely an event stream catches me up on whatever happened before I joined?** *I assumed Claude Managed Agents buffers events, so my C# code sends the user message and opens the stream afterwards.*

It doesn't catch you up. The server-sent events (SSE) stream of a Managed Agents session (beta) carries only events that occur after you connect, so anything emitted between your send and your connection never appears on it. Reverse the order and connect before sending:

```csharp
using var stream = await client.Beta.Sessions.Events.WithRawResponse.StreamStreaming(session.ID);
// Send the user message after this line, then read stream.Enumerate().
```

Keep `WithRawResponse` in that call. The plain `StreamStreaming` method puts off connecting until you first read from it, so merely calling it ahead of the send leaves the same gap open.